Claude Opus 5.6 and Claude Sonnet 5.6 are the two models covered by the change that Anthropic announced on Dec 21, 2026, which stopped thinking summaries from streaming. A thinking summary is a summary of Claude's thinking, and on these models it now arrives all at once. Earlier Claude models did not change.